Closing a custom tool call that was left open on the Messages API takes no "done" flag. After a test run ends, the application sends a block with just the call's ID and the outcome:

```json
{ "type": "tool_result", "tool_use_id": "toolu_01", "content": "227 passed, 1 failed: test_login" }
```

Only `status: "running"` keeps a call open, and this block lacks it, so the call ends. Async tools, supported by Claude Opus 4.8 and newer models, name such a block a final result. On an older model, a request containing a running result or a later result for the same call returns a 400 error.